**I already have Claude Sonnet 5 propose design options first. Can I layer on a standing rule against Inter and purple gradients?**

Yes. A short system-prompt directive steers Claude Sonnet 5 away from the generic patterns that users call "AI slop," and it works well next to proposed options or a concrete spec:

```text
<frontend_aesthetics>
NEVER use generic AI-generated aesthetics like overused font families (Inter, Roboto, Arial, system fonts), cliched color schemes (particularly purple gradients on white or dark backgrounds), predictable layouts and component patterns, and cookie-cutter design that lacks context-specific character. Use unique fonts, cohesive colors and themes, and animations for effects and micro-interactions.
</frontend_aesthetics>
```

It bans overused fonts, cliched colors, predictable layouts, and cookie-cutter design, then requests distinctive fonts, cohesive themes, and animations. The frontend-design skill in the anthropics/claude-code GitHub repository gives a fuller treatment.